# Plugin marketplaces in third-party deployments of Claude Desktop

A plugin marketplace lists its plugins in a `marketplace.json` file. In December 2026, two Claude Desktop releases changed how third-party (3P) deployments treat those lists.

**Installation.** With v19.9903.0 (2026-12-10), automatic entries in the `allowedPluginMarketplaces` setting began installing without a commit SHA and following the newest version. The change covered entries on an organization's own server and four of Anthropic's marketplaces. An administrator who wanted to keep one off had to set `installationPreference` to `available` before computers updated.

**Removal by users.** That release also separated two markings in a `marketplace.json` on an organization's gateway or configuration server. The app began reinstalling plugins marked `required` at each sync, and people could not remove them. Marking a plugin `auto_install` let people remove it.

**Paths.** For marketplaces that set `metadata.pluginRoot`, v19.9903.0 loaded a plugin stored there only if its `source` started with `./` and gave the full path from the marketplace's root. Entries written any other way needed correcting before computers updated.

**Delisting.** Five days later, v19.28495.1 (2026-12-15) made the Claude tab behave like Code: a plugin stopped loading once its marketplace's `marketplace.json` no longer listed it. Plugins that an administrator had already taken off a list stopped at this update.

**The Salesforce preset.** Also in v19.28495.1, the Salesforce marketplace preset moved to Salesforce's generally available plugin. An entry saved before then needed an edit, replacing `claude-prod` with `claude-prod-ga`.